**Owner enablement of Claude Code fast mode on Team and Enterprise**

Owner enablement is required before anyone in a Team or Enterprise organization can use Claude Code fast mode, because the feature is off by default for those organizations. An Owner turns it on explicitly at **Organization settings > Claude Code**. Without that step, enabling it through `/fast` shows "Fast mode has been disabled by your organization." The identical message appears if the organization deploys managed settings containing `fastMode: false`.